Marcus, a second-year student, is clearing out his laptop and wonders how much old coursework is worth handing to a study assistant. He has six files: two syllabi, three outlines and one graded essay.

The setup interview of the law-student plugin (`/law-student:cold-start-interview`, in Anthropic's claude-for-legal repository) sets a target of ten to twenty documents across the interview, and says more is better. Past outlines, old exams, graded essays and syllabi all qualify, and papers the student wrote count too.

With only six, Marcus falls short of ten, so the practice profile, the configuration file that the interview writes about him, gets flagged `LIMITED DATA`. The plugin's skills still work under that flag. Their outputs are thinner, though, because they are pattern-matching on less of his actual work. Adding a seminar paper and a few old exams would bring him to the threshold.